# The extra membership nobody granted

While reviewing access, Deshawn, an IT administrator at an architecture firm, finds that a build bot he assigned to one team workspace shows two memberships. He never added the second.

Nothing went wrong. In a Claude Console organization, every service account (a non-human member for CI jobs and backend services) is implicitly a `workspace_user` in the default workspace. Explicit roles are held in addition to that one. The Admin API's Python SDK call `client.beta.organization.service_accounts.workspaces.list(service_account.id)` marks the difference with an `implicit` flag. The Claude Cookbook's output for an account granted one role looks like this:

```
Default                      workspace_user         implicit
research-20260826-180659     workspace_developer    explicit
```

Deshawn's review script should therefore expect the default workspace row on every service account. The call needs `anthropic>=1.1.0` and an `org:admin` OAuth token; an Admin API key won't work on it.